A nonprofit director preparing for a board meeting notices that her list of threats to a new program is all about money. She suspects she has blind spots and wants a set of headings to check her list against. The risk-assessment skill in Anthropic's Operations plugin, published in the GitHub repository anthropics/knowledge-work-plugins, sorts risks into six categories: Operational, Financial, Compliance, Strategic, Reputational and Security.

Her existing items fit under Financial, which the skill illustrates with budget overruns. The other five headings show where she has written nothing. Operational covers items such as staffing gaps, Compliance covers audit findings, Strategic covers market changes, Reputational covers public perception, and Security covers data breaches. She can go through the six categories one by one and ask whether the program has a risk under each.